`included` and `excluded_because` appear in each `organizations` entry of an Analytics API response to a Claude for Government tenant usage key (beta). For an excluded organization, `included` is `false`, and `excluded_because` names the setting responsible: `tenant_usage_keys_off` or `analytics_api_off`. An included organization looks like this:

```json
"included": true,
"excluded_because": null
```

The usage of an excluded organization is absent from `data`, so the lack of a row for it does not mean that its usage was zero.